No turn succeeds, whatever message you send to an agent on self-hosted Claude Managed Agents under Docker Compose (a development stack). Think back to which shell launched the stack. A shell configured to talk to the local server passes that setting along, leaving the server addressing itself rather than the Claude API. Rerunning `docker compose up -d` from a shell without the setting resolves it. The setting to check for is this one:

```bash
export ANTHROPIC_BASE_URL=http://127.0.0.1:8400
```

If the stack was never started under that value, read `docker compose logs -f cma-server` to see what failed.